**How to Turn Evaluation Results into Examples for a Claude Prompt**

A prompt evaluation runs a prompt against test cases and scores each output. Its results are a ready supply of good examples, meaning input/output pairs that can be placed in the prompt to guide Claude. The steps below use a prompt that writes meal plans for athletes.

**1. Find the top-scoring rows.** In the evaluation report, each row gives a test case, its criteria, Claude's output and a score. Look for responses that scored 10. If none reached 10, take those with the highest available score.

**2. Copy the input and the output together.** The pair goes into the prompt as an example. It helps Claude understand what "perfect" output looks like for your specific use case.

**3. Place the output inside `<ideal_output>` tags.** The matching input goes inside `<sample_input>` tags.

**4. Explain why the output is good.** Write the explanation directly after the closing tag:

```
<ideal_output>
[Your example output here]
</ideal_output>

This example is well-structured, provides detailed information 
on food choices and quantities, and aligns with the athlete's 
goals and restrictions.
```

The fourth step matters because an example should be more than a bare input/output pair. A sample meal plan displays a format, and the added explanation helps Claude understand the reasoning behind a good response as well. In the explanation above, three qualities are named: the structure of the plan, the detail about foods and quantities, and the fit with the athlete's goals and restrictions. For a different task, replace these with the qualities that make your own example output ideal.